**Bedrock + Managed Agents + effort. Model list?**

Seventeen models support effort through Managed Agents on Amazon Bedrock. Effort is the setting that controls how many tokens Claude spends on a response, and in Managed Agents it goes on the agent's model object as `effort`, or in a session's model override.

The supported models are Claude Fable 5.2, Claude Fable 5.1, Claude Fable 5, Claude Mythos 5.2, Claude Mythos 5.1, Claude Opus 5.6, Claude Opus 5.5, Claude Opus 5, Claude Opus 4.8, Claude Opus 4.7, Claude Opus 4.6, Claude Opus 4.5, Claude Sonnet 5.6, Claude Sonnet 5.5, Claude Sonnet 5, Claude Sonnet 4.6 and Claude Haiku 5.5.

Leave `effort` unset and a default level applies, which for some models differs from the Messages API default.